**`#params` (Anthropic Ruby SDK, beta tool runner)**

`#params` returns the current parameters of the Anthropic Ruby SDK's beta tool runner, the automatic tool loop from `client.beta.messages.tool_runner`. Reading it shows which request parameters produced the current response. Modifying it customizes the next request. One restriction applies: `system_` and `tools` cannot change during a run unless the runner was given `thread: false`.

```ruby
runner.each_message do |message|
  puts runner.params

  runner.params.update(max_tokens: 9999)
end
```